**Q: I assumed a format example in the prompt was as strict as I could get with a Claude agent's last message. Is there something stricter?**

There is. For an agent on the Claude API, the tightest output shape is a tool that the model calls to submit its final answer. The tool's schema is the output, so the fields you define describe what comes back. An invoice-matching agent, for example, could get a submit tool whose schema holds the matched invoice, the amount and a status. This helps latency because output is written one token at a time, and narration that never gets written takes no time. Any shape can leave out content the task needs, so compare results on your eval of scored tasks.